The Linear bridge in the Linear × Claude Managed Agents quickstart (anthropics/claude-quickstarts) is the server that passes messages between Linear and a Claude Managed Agent. It is stateless. Its only routing state is the `metadata` attached to each Managed Agents session, which holds two keys: `linear_session_id` and `linear_org_id`. Because those values travel with the session itself, the project has no database and no mapping table.